Before shipping a screenplay-feedback tool, its developer sketches a guard that estimates whether a non-streaming call to Claude would run too long. She wonders whether the client library already does something similar.

It does. The Anthropic SDK validates that non-streaming Messages API requests are not expected to exceed a 10-minute timeout. The check concerns non-streaming calls, such as `client.messages.create(...)` in the Python SDK, where the app waits for one complete response.

For scripts long enough to need a large `max_tokens`, she can turn to the streaming Messages API or the Message Batches API, the two options to consider for long-running requests. If she only wants the finished reply, the Python SDK can consume a stream from `client.messages.stream(...)` and return the whole `Message` through `stream.get_final_message()`.